**Prompt cache precautions for effort sweeps**

Prompt cache handling in a Claude API effort sweep, where sample requests are replayed at each `output_config.effort` level, rests on two precautions. First, every level is tested in a session of its own, because changing top-level effort partway through a session invalidates the cache and distorts the comparison. Second, the whole sample is completed at one setting before the next starts, with the requests in a stable order, so that cache reads can be compared across settings.